**Briefing: the Tree-Structured Planning plugin**

Tree-Structured Planning is one of the plugins listed in the Claude marketplace on claude.com, at https://claude.com/marketplace/plugins/tree-structured-planning. The plugin and its maker share a name: the listing reads "Made by Tree-Structured Planning". The same name is shortened to TSP when the listing refers to plans, as in "TSP plans".

The listing opens with a one-line summary, "Tree-Structured Planning integration for coding agents." Coding agents are therefore the intended users, and the plugin's job is to connect them with TSP.

According to that listing, the integration covers four activities. An agent can read TSP plans. It can route implementation work. It can record progress back to the canvas. It can also reverse-map code to governing nodes, which means starting from a piece of code and tracing it to the nodes that govern it.

These activities move information in more than one direction. Reading brings a plan's content to the agent, while recording progress sends information from the agent back to the canvas. Reverse-mapping begins with code instead of with a plan.

"Canvas" and "governing nodes" are the listing's own words, and it uses them without defining them. Readers who want more detail are pointed to https://treestructuredplanning.com. The marketplace page also carries a "View source" link beside the label "Plugin source".